After a product launch, marketing manager Yuki faces a messy project folder where drafts, final assets and meeting notes all sit together. She wants subfolders for each kind of material, some items relocated and others duplicated into an archive, and a way to tell whether the rearranging has finished.

The Dropbox plugin for Claude organizes folders through three operations: creating, copying and moving content. Yuki can describe the arrangement in plain language, asking Claude to create the subfolders, move the drafts and copy the final assets. The plugin also includes async job-status checks. An async (asynchronous) job is one that does not finish immediately when started, and a status check reports on how it stands. These checks give Yuki a way to learn the state of the organizing work without leaving Claude.